`user.define_outcome` is the Claude Managed Agents event for outcomes, a feature that Amazon Bedrock does not support. On Bedrock (beta), a request that sends this event fails with a 400 error. If that error includes details, the value of `error.details.error_code` is `feature_unsupported_on_platform`. The details are not guaranteed to be present.